**Q: Honestly, Claude in Slack sounds like something for summarizing chat threads. Does anyone rely on it for real engineering work? Does Anthropic even use it?**

Anthropic runs Claude Tag in production as its first responder for CI/CD failures, meaning failures in its continuous integration and delivery pipelines. The blog post at `claude.com/blog/ai-ci-cd-on-call` describes how.

Claude Tag is Claude working in your team's Slack channels, available to organizations on Team and Enterprise plans. It can summarize a channel, and after setup it can also be given access to other tools, such as an issue tracker or data warehouse. With GitHub connected, for example, you can ask about a repository you granted:

```text
@Claude list the open pull requests in your-org/your-repo and who each one is waiting on
```